Hannah has just been asked to write down what her small web team should verify in every pull request, and she wants a starting list. The claude-code-setup plugin's skills reference includes one: the sample `checklist.md` for its example `pr-check` skill, a Claude Code skill that reviews a pull request against a project-specific checklist. The sample has five items:

```markdown
## PR Checklist

- [ ] Tests added for new functionality
- [ ] No console.log statements
- [ ] Error handling includes user-facing messages
- [ ] API changes are backwards compatible
- [ ] Database migrations are reversible
```

Together they cover tests for new features, leftover `console.log` calls, error handling that gives users a message, backwards compatibility of API changes, and migrations that can be undone. The file sits at `.claude/skills/pr-check/checklist.md`, next to `SKILL.md`, which tells Claude to mark each item ✅ or ❌ with an explanation.